Suppose the first synthetic test case is close but not right: your real documentation uses numbered lines, the generated documents should be longer and more detailed, or the customer query should sound more or less formal. In the Claude Cookbook's Python recipe for synthetic test data, you steer such things by changing the plan Claude produced, held in the string `planning_text`, and passing it back. Editing the planning text is one of two next steps that the recipe offers at this point; the alternative is to go on generating more test cases.